# How Claude Code interprets 401 and 403 responses from Amazon Bedrock

Claude Code reports `AWS authentication failed` in two situations: the AWS provider returned a 403, or Amazon Bedrock returned a 401. Understanding why both lead to one message requires looking at how Amazon Bedrock uses these status codes.

On Amazon Bedrock, a 403 has two meanings. The service sends it when a security token has expired, and it also sends it for an authorization denial, such as an `AccessDeniedException` caused by a missing IAM permission. Claude Code cannot distinguish one cause from the other. Refreshing credentials repairs the expired token and does nothing for the other causes, so the message proposes both courses of action:

```text
AWS authentication failed · run /login and select "Claude Platform on AWS · refresh credentials", or run `aws sso login --profile myprofile` in another terminal · if credentials are current, check AWS permissions and model access · API Error: 403 ...
```

One kind of 403 receives more specific advice. If Amazon Bedrock answers that you don't have access to the model with the specified model ID, the hint changes and directs you to the Amazon Bedrock console to enable the model for your account and region.

The 401 case follows from the same convention. Since Amazon Bedrock does not report token expiry as a 401, Claude Code does not place a Bedrock 401 under its other AWS message, `AWS credentials expired or invalid`. It shows `AWS authentication failed` instead. A 401 from that endpoint typically originates somewhere else in the request path, and a corporate proxy is one example.